**Wanting both a thinking budget and a guaranteed tool call**

These two wishes conflict on the Claude API. A request that sets its own thinking budget with `budget_tokens`, as in `thinking: {"type": "enabled", "budget_tokens": 10000}`, can't force a tool call, whichever Claude model receives it. The way to get tool use is to keep `tool_choice` at `{"type": "auto"}`, where Claude determines whether to call a tool, and to state in the prompt when the tool applies. This thinking mode is named manual extended thinking.